# Troubleshooting: usage figures changed after Claude Desktop 19.39161.1

**Applies to:** third-party (3P) deployments of Claude Desktop that updated to v19.39161.1 (2026-12-17).

**Symptom:** provider costs, rate-limit errors or telemetry totals look different from before the update. Four changes in that release affect them.

*Telemetry totals rose, but people did no more work.* Claude Code's OpenTelemetry data began counting every billed reply, stopped and retried replies among them, so higher totals can come from the counting alone. Every try got a separate `api_request` event. Sum the events of a request to get its total.

*Large jobs cost more or hit rate limits.* The number of subagents that one session can run at the same time went up from 20 to 64, or to 32 on computers with 4 GB of memory or less. Set your own limit with `CLAUDE_CODE_MAX_CONCURRENT_SUBAGENTS` under `env` in Claude Code's managed settings. When that is your first managed setting, add `parentSettingsBehavior` with the value `"merge"` so that Desktop's policy is kept. On Windows, where people use WSL sessions, set `disableWslSessions` to `false` in machine policy as well.

*The provider shows work at times when nobody was at the computer.* Code sessions cut off by a quit or an update started resuming at the next launch without being opened, as tasks do. Ask people to press Stop before quitting when they don't want a session to continue.

*Long conversations became cheaper.* In the Claude tab, conversations with Claude Sonnet 5.5 and Claude Haiku 5.5 began to be summarized at about 467,000 tokens, a change that costs less.